`allow` and `deny` are the verdicts that an organization's AI security server returns for an Inference hooks file check, a Claude Enterprise beta that covers claude.ai uploads. With **Check files** and **Enforce verdicts** on, outside shadow mode and inside the rollout percentage, `allow` lets the file proceed as usual. A `deny` refuses that upload, so Anthropic doesn't store the file or pass that upload to Claude.